**Unpublishing an entire MCP server at once**

When a whole project is archived, its publisher can take every published version of the Model Context Protocol (MCP) server out of discovery in the MCP Registry (in preview) with one command. The metadata remains as a historical record, because the registry never removes it permanently. Leave the version number off, name only the server, and add the `--all-versions` flag to `mcp-publisher status`:

```bash
# Delete all versions
mcp-publisher status --status deleted --all-versions --message "Project archived" \
  io.github.my-username/my-server
```